A person who wants to hand off a whole piece of knowledge work and come back to a finished result, without steering Claude prompt by prompt, is looking for Claude Cowork. The results include synthesized research, organized files, and formatted documents, among other deliverables. Claude produces them by carrying out complex, multi-step tasks for the person who delegated them. This agentic way of working reaches beyond coding, and Claude Cowork offers it in Claude.ai and in the Claude Desktop app.